The bookkeeper at a pottery studio was puzzled to see Claude API charges on the studio's account after its owner agreed to "just try out" a glaze-recipe assistant built by a friend. The charges are expected.

The assistant is a Linked billing app, part of a Claude Platform feature in beta on the Claude API where an organization linked to an app pays for requests the app bills to it. The owner was on the app's **Test users** list and linked the studio's organization. Testing uses real money: Anthropic charges a test user's organization for those requests exactly as it charges any customer. A developer should say so when inviting testers, and can add that anyone linking before the app is live must set a monthly spend cap of $50 USD or less.